Knowledge of policies and products reaches a MyChatBot sales agent through a Claude chat. Shipping rules and a returns policy, once explained to Claude, become an FAQ that Claude writes and the agent quotes from. A product feed becomes a complete imported catalog that is indexed, can be searched, and can be filtered by the attributes customers ask about. Both routes are features of the MyChatBot connector.